Consider two Azure services, each with its own managed identity, that both exchange Microsoft Entra tokens for Claude API access through Workload Identity Federation. If a single rule authorizes both identities, disabling it affects both services. Being able to revoke one service alone depends on how the rules are divided: create a separate federation rule for each managed identity, with `claims.oid` set to that identity's full object ID.